**A second `user.message` to the same session**

A `user.message` event sent to a session ID that has already handled a turn becomes a follow-up turn in that Claude Managed Agents session. In the Anthropic Python SDK, the call is the same beta method used for the first task, `client.beta.sessions.events.send`, after which the caller streams events again. The container filesystem and the conversation history both persist across turns.

```python
client.beta.sessions.events.send(
    session_id,
    events=[{"type": "user.message", "content": [{"type": "text", "text": text}]}],
)
for ev in client.beta.sessions.events.stream(session_id):
    if ev.type in ("session.status_idle", "session.status_terminated"):
        break
```